**A one-line request that needs more structure**

Priya coordinates volunteers for a food bank. She types "write a message to volunteers" into Claude and wonders what else she should have said.

An effective prompt for Claude, Anthropic's AI assistant, has three parts. It sets the stage, which means giving context. It defines the task, which is the action Claude should take. It specifies rules, which cover format and style. Priya's request could become:

```
I coordinate volunteers for a food bank, and we are short of drivers for Saturday.
Write a message asking current volunteers to sign up for a shift.
Keep it to one short paragraph, warm in tone, with no bullet points.
```

The first line is the context, the second is the action, and the third gives the format and style rules.